**`ANTHROPIC_API_KEY` and `ANTHROPIC_AUTH_TOKEN` in message read failures**

On Claude Platform, `ANTHROPIC_API_KEY` and `ANTHROPIC_AUTH_TOKEN` are worth inspecting when Safety Cases API message reads (requests to read a flagged message) fail. For a 403, or for a 404 on every read, unset both variables if they hold credentials other than the access token for flagged messages:

```bash
unset ANTHROPIC_API_KEY ANTHROPIC_AUTH_TOKEN
```

For a 401, the advice is narrower: unset `ANTHROPIC_AUTH_TOKEN` if it holds an old token.